# Code Review: Rotating a Header on a Claude API Telemetry Destination

A pull request rotates a collector token on a telemetry destination, the OTLP/HTTP endpoint to which the Claude API exports OpenTelemetry spans. It calls the beta endpoint `POST /v1/organizations/telemetry_destinations/{destination_id}`. The destination has five headers: `X-Token`, `x-team`, `x-env`, `x-region` and `x-legacy`. The proposed body:

```json
{"headers": {"x-token": "rotated-value"}}
```

**Missing `endpoint_url`.** Any request that sets a header value must include `endpoint_url`. The current URL is accepted.

**Letter case is fine.** Headers merge by name, and names compare case-insensitively, so `x-token` replaces `X-Token`. Headers left out of the map don't change.

**Byte accounting.** Once a request sets a value, each stored value it doesn't set counts as 4,096 bytes toward the 16,384-byte limit, since the real length can't be read. With four or more other headers, their values need to be sent again. The resulting set must also respect the same limits as on create.

**Removing `x-legacy`.** The author asked about `"headers": null`. The `headers` field can't be `null`, and neither can `state` or `workspaces`. An individual header value can, and that removes the header. The other places that accept `null` are `display_name`, `traces`, `traces.endpoint_url`, `traces.content_mode` and `traces.max_content_bytes`.

Revised body, which keeps the current URL:

```json
{
  "endpoint_url": "https://otel.example.com",
  "headers": {
    "x-token": "rotated-value",
    "x-team": "platform",
    "x-env": "prod",
    "x-region": "west",
    "x-legacy": null
  }
}
```

**Verification.** The returned `BetaTelemetryDestination` lists `header_names`, which the script can check. It also carries `id`, `type`, `created_at`, `updated_at`, `display_name`, `endpoint_url`, `state`, `workspaces`, `traces` and `delivery_health.traces`.